**Hiding commit and PR attribution in Claude Code**

A developer who wants no attribution on commits or pull requests got a single switch for it in Claude Code 2.1.281. Before turning it on, check which CLI versions read the file: an older one skips any settings file containing the switch, so files used by several versions should stay with the object form. The switch is this line in `settings.json`:

```json
"attribution": false
```